**Reading part of a Claude memory file**

To read only some lines of a stored text file, Claude sends a start line and an end line, and your handler returns that span. An end value of `-1` means the rest of the file, so the request below covers line 50 onward. The pair goes in `view_range`, an optional parameter that applies to text-file views. It belongs to `view`, the command in the Claude API memory tool that displays file contents and directory contents.

```json
{
  "command": "view",
  "path": "/memories/notes.txt",
  "view_range": [50, -1]
}
```